`fallback_message` is an entry that shows up in a response's `usage.iterations` when a server-side fallback model wrote the reply. On a Claude message thread, the Messages API beta (header `message-threads-2026-08-12`) that keeps a conversation on the server, such a response is not stored. The reason is that a thread keeps one model. A continue request that names this response's `id` as `previous_message_id` has no stored turn to build on, and an unstored previous turn is among the causes of a 404 `thread_not_found`.